**Lookup guide: which streaming event holds which piece of a Claude web search**

A streaming request to the Claude Messages API returns server-sent events (SSE), and the details of a web search are spread across several of them. The table maps each question to the event that answers it, with values from a sample `claude-opus-5-6` stream about New York City weather. Amazon Bedrock's `bedrock-runtime` endpoint does not stream plain SSE.

| Question | Event | What to read |
|---|---|---|
| Has a search call begun? | `content_block_start` | `"type":"server_tool_use"` with `"name":"web_search"` |
| What identifies the call? | the same event | `id`, here `srvtoolu_014hJH82Qum7Td6UV8gDXThB` |
| Which call produced these results? | `content_block_start` of the `web_search_tool_result` block | `tool_use_id` |
| Which pages came back? | the same event | the `content` array |
| How many searches ran? | final `message_delta` | `usage.server_tool_use.web_search_requests` |

The opening event of the call does not reveal the query, because its `input` is still `{}`. The results occupy a block of their own, and the link between the two blocks is that the result's `tool_use_id` repeats the call's `id`.

Every entry in the results array has `"type":"web_search_result"` and four fields: `title`, `url`, `encrypted_content` and `page_age`. The last of these may be `null`, as it was for the first result in the sample.

Token counts appear in two places, so the choice of event matters. The sample's `message_start` event gave `input_tokens` as 2679, while its closing `message_delta` gave 10682. The opening figure of a web search stream can therefore understate the final one. That closing `usage` object also holds `cache_creation_input_tokens`, `cache_read_input_tokens` and `output_tokens`, next to `"server_tool_use":{"web_search_requests":1}`.